A junior attorney files everything involving an outside supplier as a purchase. One document in that folder is his company's own template, sent to a vendor as part of a reseller arrangement, and he assumes buyer positions apply. The vendor-agreement-review skill in Anthropic's commercial-legal plugin (repository anthropics/claude-for-legal) anticipates this mix-up. The skill is typically used for purchasing-side contracts, where vendors supply the company. Its side check, the step that establishes whether the company is buying or selling before a playbook is applied, still runs. The stated reason is that a "vendor agreement" could be the company's own template sent to a vendor as part of a reseller arrangement, which is sales-side. For his document, the matching config section is `### Sales-side playbook`, and the output is to note that side.